**Covering every Agent Sandbox resource type in the cluster check**

Before a Google Kubernetes Engine upgrade affects self-hosted Claude Managed Agents, find out which Agent Sandbox API versions the cluster has stored for sandboxes, claims, templates and warm pools. Any `v1alpha1` in the output calls for a migration. Three of the custom resource definitions carry `extensions` in their names, and the one for sandboxes does not:

```bash
kubectl get crd sandboxes.agents.x-k8s.io -o jsonpath='{.status.storedVersions}'
kubectl get crd sandboxclaims.extensions.agents.x-k8s.io -o jsonpath='{.status.storedVersions}'
kubectl get crd sandboxtemplates.extensions.agents.x-k8s.io -o jsonpath='{.status.storedVersions}'
kubectl get crd sandboxwarmpools.extensions.agents.x-k8s.io -o jsonpath='{.status.storedVersions}'
```